**What can I actually do with the Sprinto plugin for Claude? I saw it in the marketplace but I'm not sure what it covers.**

The Sprinto plugin is listed in the Claude marketplace at claude.com/marketplace/plugins/sprinto-mcp-plugins, and it is meant for authorized users of an organization. According to its listing, those users can inspect compliance status, search policies and evidence, and answer security questionnaires. It also lets them manage audits, controls, risks, vendors, people, policies, tasks and evidence, and the description adds "and much more." Its tools include actions such as `action__ADD_POLICY`, `action__ADD_VENDORS` and `action__ADD_CONTROL_TO_AUDIT`. Before relying on it, keep the listing's caution in mind: use plugins only from developers you trust, since Anthropic does not control which tools a developer makes available.